**Chatty question, sorry! Our service gets SPIFFE JWTs for an internal metrics backend and also for Claude. Could a metrics token be used against the Claude API?**

It could if your Anthropic federation rule has no `audience` matcher. Such a rule accepts JWT-SVIDs (signed SPIFFE identity tokens) issued for any audience, including ones your workload requested for unrelated relying parties like that metrics backend.

Always set `audience` in the Workload Identity Federation rule:

```json
"match": {
  "subject_prefix": "spiffe://prod.example.com/ns/inference/sa/worker",
  "audience": "https://api.anthropic.com"
}
```

Then request tokens with the identical value, either in spiffe-helper's configuration or in your SPIFFE Workload API call. With both sides aligned, Anthropic rejects SVIDs that were issued for other relying parties.